clinical-note-extract and doc-extract are two extraction skills in the Claude for Healthcare plugin (GitHub repository anthropics/healthcare). The clinical-note-extract skill takes clinical notes and extracts structured data from them, with span-level provenance and null-safety. The doc-extract skill does a plainer job: given a document file, it extracts plain text. Its supported formats are PDF, DOCX, XLSX, PPTX, RTF, and plain text/markdown/HTML.